**A custom loop that delegates each session**

A property-management company triages maintenance requests with Claude Managed Agents (beta) in a self-hosted sandbox environment. The TypeScript developer wants to log every job as it arrives, so he wrote his own loop, then passes each job to the prebuilt worker to do the actual running. He is unsure which of the two should report that the job is over.

His loop uses `new WorkPoller()`, the SDK helper that polls the work queue, and calls `handleItem()` on `EnvironmentWorker`, the method that handles one work item already claimed by a poller. `handleItem()` posts the stop signal itself. The poller, by default, also posts a stop once the loop body finishes. So he should set `autoStop` to `false`.

In Python the same rule reads `auto_stop` set to `False` with `handle_item()`. In Go, it is `AutoStop` set to `param.NewOpt(false)` with `HandleItem()`.